**Feeding earlier test cases into the next generation**

Every synthetic test case Claude produces can serve as an example for the one after it. The Claude Cookbook notebook "Generate synthetic test data for your prompt template" (Python SDK, model `claude-sonnet-5-5`) builds this chain by storing each parsed case, a dictionary of variable names and values called `extracted_variables`. The notebook-defined generation function `get_test_data` then receives the stored cases along with the prompt template and `planning_text`, the plan Claude should follow. The list that carries the cases from call to call is `USER_EXAMPLES`.

```python
USER_EXAMPLES = []
result = get_test_data(prompt_template, USER_EXAMPLES, planning_text)
# parse result into extracted_variables, then:
USER_EXAMPLES.append(extracted_variables)
result = get_test_data(prompt_template, USER_EXAMPLES, planning_text)
```